Reducing schema complexity is the fix when a Claude structured outputs request exceeds the internal limits on the size of compiled schemas. Such a request has schemas whose complexity, taken together, is more than the Claude API can efficiently compile. Features like union types, optional parameters, nested objects, and the number of tools interact to enlarge the compiled result. A developer can recognize the case by its response, which is a 400 error carrying the text `Schema is too complex for compilation.`